Effort lets a developer trade depth for speed and cost while staying on one Claude model. It controls how many tokens Claude spends on a response, and with thinking it changes how readily and how deeply Claude reasons before answering. Raise effort when answers are shallow. Lower it when routine requests cost too much or take too long, or when long thinking uses all of `max_tokens` before the answer starts. In Managed Agents, effort is set on the agent's model.